**How long Claude Code waits on a site that won't accept a connection**

Ten seconds became the wait before Claude Code abandons a site that is not accepting a connection. The wait used to run as long as 30 seconds, and it was cut on January 5, 2027, with Claude Code 2.1.359. The tool concerned is WebFetch, which Claude uses to retrieve pages. A user who wants something other than the 10-second limit can set an environment variable that takes its place, named `CLAUDE_CODE_WEBFETCH_SILENCE_MS`.